**Internal help desk reply: "Was my memory store too big?"**

Hi Priya,

You asked why your dream failed with `memory_store_org_limit_exceeded` when your store holds only a modest set of notes. For others reading: a dream is the asynchronous Claude Managed Agents job (research preview, Claude API) that reads a memory store and past session transcripts and writes a reorganized store.

That error is not about size. It means our organization hit its memory-store cap at the moment the pipeline was provisioning working storage. The size error has a different `error.type`, `input_memory_store_too_large`, raised when the input store exceeds the pipeline's size limit. Trimming your notes addresses the second error, not the one you got.

Two more values are worth knowing. `timeout` says the pipeline went over its runtime budget, and `internal_error` labels a pipeline failure that was not classified. Other types can appear too, because the published list is not exhaustive.

To see how far your run got, look at the dream's `session_id`. Once a dream is `running`, that field identifies the session executing the pipeline. During a run you can stream its events and watch reads and writes as they happen. When the dream hits a terminal state the session is archived rather than deleted, so the transcript can still be read.

One habit bears on the cap. A `failed` or `canceled` dream leaves its output store behind with whatever partial contents were written, so that you can inspect them. Archiving the dream does nothing to that store. If your earlier test runs left stores you have no use for, remove them yourself through the Memory Stores API.

Best,
Platform team